Museum visitors ask questions at a kiosk, and the screen should show Claude's answer only when it is whole. As a stopgap, the developer hides any reply shorter than fifty characters, which also discards perfectly good one-line answers.

Length is the wrong signal. The Claude Messages API states in `stop_reason` why generation ended, and `end_turn`, the most common value, means that Claude completed its response naturally and the response can be used. In Python:

```python
client = anthropic.Anthropic()

response = client.messages.create(
    model="claude-opus-5-6",
    max_tokens=1024,
    messages=[{"role": "user", "content": "What is a fresco?"}],
)
if response.stop_reason == "end_turn":
    for block in response.content:
        if block.type == "text":
            print(block.text)
```

One exception matters if the kiosk later adopts async tools: a tool call can still be running when `end_turn` arrives, and its result has to be sent once it is ready.